An esports league prototyped its match-scheduling bot in Python, but the production service is written in Go and the web team works in TypeScript. Both teams ask whether they must hand-write the cycle of calling Claude, running functions and sending results back.

They don't. The tool runner, the SDK abstraction that runs this loop, sits under the beta namespace in these Claude SDKs, and the call that starts it is spelled differently in each:

- Python: `client.beta.messages.tool_runner()`
- TypeScript: `client.beta.messages.toolRunner()`
- Java: `client.beta().messages().toolRunner()`
- PHP: `$client->beta->messages->toolRunner()`
- C#: `client.Beta.Messages.ToolRunner()`
- Go: `client.Beta.Messages.NewToolRunner()`

The Go service calls `NewToolRunner()`, and the web team calls `toolRunner()`. In each case the developer defines tools as functions, passes the list to the runner and retrieves the final message when the loop completes.